**The accepted-token-version field for an Entra bootstrap registration**

The accepted-token-version field sits in the **Manifest** of a Microsoft Entra app registration, shown as `accessTokenAcceptedVersion` or `api.requestedAccessTokenVersion` depending on the manifest view. For a Claude Desktop bootstrap server, the HTTPS endpoint that validates tokens and returns configuration, set whichever name appears to `2`. A new registration otherwise emits v1-format access tokens, with `iss` `https://sts.windows.net/TENANT/` and `aud` `api://CLIENT_ID`. Where the field cannot be changed, the bootstrap server must accept both the v1 and v2 forms.